**Q: I assumed reading Claude Academy enrollments through the Admin API was still a beta that any Claude plan could try. Is that correct?**

No, on both points. The feature is generally available, and it is offered on Claude Enterprise plans, to eligible Enterprise organizations. Anthropic's Claude changelog lists the account type as Enterprise and the department as IT and admins, the people the feature is aimed at. An eligible organization can use the read-only endpoint `GET /v1/organizations/academy/enrollments` to read its current members' Claude Academy enrollments, status and completion dates for courses that count toward the organization.